Context isolation is one benefit of subagents, the separate agent instances that a main agent spawns in the Claude Agent SDK. Each subagent runs in its own conversation. That conversation starts fresh, with one exception: a subagent that is a fork does not begin from a fresh conversation. For forks and ordinary subagents alike, intermediate tool calls and their results stay inside the subagent, and only its final message returns to the parent agent.